**Can a Claude Team plan have a OneLogin SCIM mismatch?**

An admin on a Claude Team plan whose people have trouble logging in through OneLogin can rule out one cause right away. A conflict between provisioned emails and login emails needs SCIM provisioning to exist, and Team plans don't have it. The scenario only arises where SCIM is in use, which means an Enterprise plan or a Console organization that provisions people that way. Those organizations are the ones exposed to the OneLogin SSO/SCIM email mismatch.